Someone who returns to the same kind of work in Cowork again and again, and doesn't want to re-attach folders or repeat guidance each time, can bundle that setup once. Local folders for Claude to read and write, standing instructions, helpful links and a dedicated memory store all go into a Cowork project, and Claude begins every session there already configured. Because these projects are stored locally, they don't sync to the cloud and other people can't be given a share of them.